Make, the Claude marketplace plugin that turns recurring work into cloud-running Make automations and AI Agents, keeps what it builds open to view. In the words of its listing, "Everything stays visible in Make's visual landscape, so you can inspect and change it anytime." An automation or agent created from Claude can therefore be examined and edited there later.